**`user_profile_not_billable` on every request for one customer**

If `user_profile_not_billable` (HTTP `403`) hits each request that you bill to a particular customer, their organization may not be eligible for Claude Platform linked billing (beta). Eligibility requires that the organization pay Anthropic directly. Certain organizations that are billed through a cloud marketplace manage to complete the link, yet the Claude API then refuses all requests charged to them. The organization's status isn't visible from your side, so ask the customer how their organization pays for its Claude API usage.